The pilot grid in Anthropic's article "The path to an AI-native SDLC" judges a pilot after 30 days live on two measures, speed and revert rate, with 15 days to ship as its speed target. If the target is met and reverts are not up, roll out to more teams. If it is met but the revert rate is up, add tests for missed bugs. If shipping takes longer and reverts are not up, recheck the bottleneck. If shipping takes longer and reverts are up, go back to shadow mode. Results are compared to the baseline.